The Claude Platform deprecation announced on the last day of June 2025 applied to one model from the Opus line. A team auditing which Claude models its older API integrations still call should know that the model named in Anthropic's June 30, 2025 announcement was Claude Opus 3. It is a different model from Claude Opus 4, which had launched on May 22, 2025, and from Claude Opus 4.1, which followed on August 5, 2025.